Searching error text for keywords is how Sione Taufa's Python service for a surf-school newsletter decides what went wrong with a Claude call. The list of keywords keeps growing, and he wants something sturdier.

The Claude API's client SDK offers typed exceptions, meaning that errors are raised as distinct types which code can handle by kind instead of by matching text. The Claude API errors page at https://platform.claude.com/docs/en/api/errors is the reference for this. It explains the HTTP status codes that the API returns, the shape of an error response, and request IDs.

One case that his service can meet is a rejected beta, an experimental feature named in the `anthropic-beta` header. An invalid name, or a beta that his organization can't access, returns a `400` with the error type `invalid_request_error`, a message and a top-level `request_id`.